**Q: Our plan is one agent that writes features, one that writes tests and one that reviews code, like a human team. That's the sensible split, isn't it?**

Often it isn't. Anthropic's article "Building multi-agent systems: When and how to use them" calls this problem-centric decomposition, meaning work divided by its type, and describes it as often counterproductive. The arrangement creates constant coordination overhead, and each handoff between agents loses context. In your setup, the test-writing agent would not know why certain implementation decisions were made, and the code-reviewing agent would lack the context of the exploration and iteration that produced the code.